**Q: I finished a change with Claude Code. Can it open the pull request for me, or do I have to write that up myself?**

Claude Code can create it. The quickest route is a single request such as "create a pr for my changes". For more control, guide Claude through three prompts in order:

```text
summarize the changes I've made to the authentication module
```

```text
create a pr
```

```text
enhance the PR description with more context about the security improvements
```

Adapt the wording to your own module and goals. Whichever route you take, review the generated pull request yourself before you submit it, and ask Claude to highlight any potential risks or considerations in the change.